Zencoder, which builds AI coding agents for professional developers, used Claude to process more than a million lines of code across multiple repositories simultaneously, according to Anthropic's customer case study. The case study also reports that the Claude Agent SDK helped Zencoder create agents with deep multi-repository awareness, meaning agents that can understand architecture and track dependencies.